**Claude Docs, Slides, and Design: exports and mobile editing**

Claude Docs, Slides, and Design, which left beta on October 8, 2026, offer exports that keep their formatting, according to Anthropic. PowerPoint and PDF downloads look like what the user made in the editor, and decks go straight to Google Slides as editable files. A doc, deck, or design can also be changed on a phone through the Claude mobile app.